**Does `allowAllClaudeAiMcps` bring connectors back on a self-hosted runner? What about the desktop app?**

It doesn't help on the runner. When the host running a Claude Code cloud session, such as a self-hosted runner host, has a `managed-mcp.json` (the administrator's fixed MCP server file), that session's connectors are suppressed regardless of whether `allowAllClaudeAiMcps` is set.

The desktop app is the opposite case. Connectors that the Claude desktop app delivers to its local and SSH sessions are outside the reach of any `managed-mcp.json`.

Both kinds of session receive connectors by a different route, while `allowAllClaudeAiMcps` affects only the claude.ai connectors that Claude Code fetches itself.